`ThinkingConfigParam?` converts implicitly from the concrete thinking variant classes of the Anthropic C# SDK. As a result, an instance of a class such as `ThinkingConfigAdaptive` can be placed straight into `MessageCreateParams.Thinking`, and no wrapper object has to be built around it. This Claude Opus 5.6 request relies on that conversion:

```csharp
var parameters = new MessageCreateParams
{
    Model = "claude-opus-5-6",
    MaxTokens = 16000,
    Thinking = new ThinkingConfigAdaptive { Display = Display.Summarized },
    Messages = [new UserMessageParam { Content = "Solve: 27 * 453" }],
};
```